`workflow_run.created` is an event in Claude Managed Agents (beta) that describes a workflow run as the run starts. A workflow run is the execution of a program that an agent wrote to run many agents. The event shows three things: the run's name, its description, and its phases, which are the named stages of the run. You follow runs on the session's event stream.